Attributing a nonconformance to a supplier is treated as a commercially significant claim, so a human has to own it before sourcing begins. A supplier-caused flag lacking approval is therefore reported as a finding in need of an owner instead of being acted on. A flag missing its `part_revision` field stops the work too, because the check of the revision has no way to clear. Both blocks are rules of the `supplier-quote-request` skill in the Claude for Manufacturing plugin.